**The owner's test prompts never reach the server**

The founder of a robotics startup wants only the firmware group screened at first. She assigns herself the firmware role, sends Claude a test prompt, and her screening server logs nothing.

Her Claude Enterprise organization uses Inference hooks, which send prompts and tool calls to an AI security server for an allow or deny verdict. A partial trial takes three steps: turn on **Limit by role**, set **Inspect** to **Only selected roles**, and pick the roles in the dialog box that opens.

After that, a member is inspected only when two things are true: the member is set to **Custom roles** and is assigned a selected role. Anyone set to another role, including **User**, **Owner** or **Primary owner**, goes uninspected despite holding a selected role. As an **Owner**, she needs a teammate who meets both conditions to send the test.